Claude Opus 5.5, Claude Opus 5, Claude Opus 4.8, Claude Sonnet 5.6, Claude Sonnet 5.5, Claude Sonnet 5 and Claude Haiku 5.5 support threshold compaction on three platforms alike: Claude Models on Google Cloud (Google managed), Microsoft Foundry (hosted on Anthropic) and Microsoft Foundry (hosted on Azure). Threshold compaction, a Messages API beta, summarizes older context automatically at a token threshold. On Microsoft Foundry (hosted on Azure), these seven models make up the entire supported list.